The budget gate in Claude Managed Agents is a check the platform makes ahead of each model request: if the session's consumed list cost has reached the cap, the thread pauses, and the session goes idle with `stop_reason: budget_reached` instead of terminating. This gate is why a session budget is the right tool for a spend limit. Polling usage from client code and sending an interrupt when the number looks too high is the approach to avoid.